Nobody is exempt by role from Claude Tag read-only mode, the organization setting that limits manual Claude Tag changes. While it is on, claude.ai and Slack refuse the restricted kinds of change from any person, and that includes organization owners. An owner who tries to detach a Claude Tag Bundle or turn Claude off by hand falls under the same restriction as everyone else. The mode is part of the beta Claude Tag API offering for Claude Enterprise organizations.